# Ordinary and async tool calls compared

Custom tools on the Claude Messages API can be answered in two ways. The ordinary way returns one result for each call. Async tools, a stable feature on supported models such as `claude-sonnet-5-5`, let one call receive several results.

| | Ordinary call | Async call |
| --- | --- | --- |
| Results per call | One | More than one |
| Conversation while the tool runs | Stops until the result arrives | Goes on |
| Suited to | Tools that return in seconds | Tools that take minutes |
| Typical tools | A quick lookup | A test run, a build, a job on another system |

**What separates the results.** A `tool_result` block with `status: "running"` is called a running result, and it leaves the call open. Every other `tool_result` block is a final result, which ends the call.

**The cost of staying ordinary.** Suppose that Claude calls a slow test tool and two quick file tools at the same time. Without async tools, it receives nothing until the tests return, including the output of the quick tools.

**The cost of going async.** Sending a result later usually takes another request and a response. A tool that finishes in seconds is therefore simpler to answer with an ordinary result.

**Who runs the loop.** On the Messages API, your application runs the tool loop for both kinds of call. A team that wants Anthropic to run the loop uses async tools in Claude Managed Agents instead.